A developer reviewing a multi-step clinical workflow has two worries: that the assistant will fill its context by reading every instruction file up front, and that one failure will lose the work done so far. The clinical-trial-protocol skill in Anthropic's anthropics/healthcare GitHub repository has a rule for each. Every step is a subskill, a markdown file in the `references/` directory, and the skill tells Claude to load these on demand. Claude is to read a step's file only when that step is ready to execute, not before, and then execute all instructions within it. The skill's stated reason is that pre-reading all subskills wastes context and memory. If a step fails, the skill tells Claude to ask the user to retry or exit and to save the current state so that the workflow can be resumed.